**Which platforms have Claude Opus 5.5? And fast mode?**

Claude Opus 5.5 (`claude-opus-5-5`), launched on September 22, 2026, is offered on five platforms:

- the Claude API
- Claude in Amazon Bedrock
- Claude Platform on AWS
- Claude Models on Google Cloud (Google managed)
- Claude in Microsoft Foundry

Fast mode is available for Claude Opus 5.5 on the Claude API, and it is in research preview.

Platform also matters if you use computer use with this model. The Claude API and Claude Models on Google Cloud (Google managed) require the `computer_toolset_20260801` toolset and return a 400 error for the earlier `computer_20251124` tool, whereas Amazon Bedrock still accepts `computer_20251124`.